**How to review ElevenAgents voice agents from a Claude chat**

This guide is for someone who already runs voice or chat agents in ElevenAgents and wants to examine them through the ElevenLabs plugin for Claude. The steps are in one reasonable order rather than a required one, apart from the sign-in, which comes first.

1. **Connect the workspace.** Open claude.com/marketplace/plugins/elevenlabs, choose "Add to Claude" and sign in with ElevenLabs. The plugin links Claude to your ElevenLabs workspace, so the remaining work stays in the chat.

2. **Look at what the agents have been doing.** Ask Claude to review conversations and read transcripts. You can also explore the topics that your agents handle.

3. **Work with triage tickets.** The plugin's tool list has four tools for them. Two are named for creating tickets, `agents_create_triage_ticket` and `agents_create_manual_triage_ticket`. Two are named for adding comments, `agents_add_triage_ticket_comment` and `agents_add_triage_ticket_turn_comment`.

4. **Compare the agents.** The plugin can compare configurations, which shows how one agent's setup differs from another's.

5. **Estimate before you change anything.** The listing states that you can estimate large language model (LLM) usage and cost before making changes, and `agents_calculate_llm_usage` is among the tools.

6. **Copy what performs best.** Ask Claude to duplicate your best-performing agents.

7. **Deploy.** Request a shareable widget link, which the plugin provides for deploying an agent.